**The stop reason as a check on empty thinking (Claude Opus 5.6, Claude Sonnet 5.6)**

The stop reason of a Claude API response shows whether a refusal or the output limit cut the reasoning off. It is worth checking on Claude Opus 5.6 and Claude Sonnet 5.6, which can return an empty thinking block even when `display` in `thinking` is `"summarized"`. An empty block may also appear in a response that ended normally. Provided it has a signature, the block is valid and goes back to the API like any other.